A community theater's box-office assistant is being written in Rust. The plan lists three conveniences: automatic execution of the seat-lookup functions Claude asks for, a second model when a request is refused, and a hookup to the venue's MCP server.

Anthropic's Rust SDK (in beta) lacks the helper for each of these, and each has a replacement.

| Missing helper | What to use |
|---|---|
| Tool runner | A manual tool-use loop in the assistant's own code |
| Refusal fallback middleware | Server-side `fallbacks` |
| MCP helpers | The MCP connector, or the server's tools declared as the app's own |

The middle row has an exception. On a platform that doesn't offer `fallbacks`, the assistant has to retry on the fallback model itself. The team should budget time for writing the seat-lookup loop by hand, and choose one of the two MCP routes.